To change the way Claude formats its responses in Claude Code, write a custom set of instructions that adjusts how it works. That kind of instruction set is called an output style, and each one is a Markdown file in the `output-styles/` folder. Use `.claude/output-styles/` to limit a style to one project, or `~/.claude/output-styles/` to make it available in every project on the machine.